**Moving system instructions from the Claude API to Bedrock**

Developers coming from Anthropic's Claude API may be used to placing a `system`-role entry inside the `messages` array rather than editing the top-level field. That technique, known as mid-conversation system messages, is supported by only some Claude models on the Claude API, and Amazon Bedrock doesn't offer it. Code that runs Claude on Bedrock supplies its instructions with every `converse` call through the top-level `system` parameter, written in Python as `system=[{"text": system_prompt}]`.